When payroll moves by more than 10% from the prior pay period, the owner is owed one sentence on what drove the change. Sample drivers in Anthropic's payroll-prep skill include Dee's first full week and Marcus's overtime on the Maple St callback. Where the data does not reveal a cause, Claude is instructed to report that plainly and not to propose a theory. This element of the run sheet in the Small Business plugin is called the variance line.